**Q: One person on our legal team knows exactly how we review contracts, and everyone else has to ask her. Is there anything in Claude Cowork that gets that knowledge out of one head?**

Plugins address this. A Claude Cowork plugin is a packaged set of skills (playbooks for tasks) built around a job, and it teaches Claude how your team works. With a legal plugin installed, Claude knows your contract playbook; with a finance plugin, it knows the way your team analyzes equities. Because the expertise comes along with the install instead of staying with one colleague, her playbook becomes a shared toolkit that anyone on the team can install. If you start from one of Anthropic's marketplace plugins, its workflow is generic, so customize it with your own templates, definitions and steps.